`cache_control` breakpoints are the first thing to look for when assessing prompt caching in a Claude API application: the review asks whether requests already contain them. The second step is to see what two usage fields show in practice. `cache_read_input_tokens` counts input tokens read from the cache, and `cache_creation_input_tokens` counts input tokens written to it.